**I'm on a message thread and forgot to declare the wait tool. Can I just pass `tools` in my next continue request?**

No. On a message thread in the Claude Messages API, a continue request can't send `tools`. To declare the wait tool, which a request with running or late tool results needs, replay the conversation in a new create request that includes the wait tool in `tools`.

Replay is also how you turn async tool calls into ordinary calls with one final result each. Make the edits in your own copy of the conversation, such as replacing first results and removing late ones, and then send the edited conversation as a new create request.